**Distributing a Claude Code plugin as a hosted zip**

A plugin packaged as a zip can be installed directly from a web address. The zip can hold the plugin root at its top or nested inside one directory, and Claude Code accepts either layout. The address has to begin with `https://`; loopback, link-local, and cloud-metadata hosts aren't allowed. In the plugin's `marketplace.json` entry, the address goes in the `url` field of an `archive` plugin source.